AI Fluency for Scientists (beta), a Claude Academy course, gives a format that makes Claude's answers about a journal's AI policy checkable. After listing their questions about the policy, learners add:

```
For each question, give me a one-sentence answer, the exact quote it rests on, and the heading of the section the quote is in. If the document doesn't answer a question, say so, and tell me which other document might.
```